**Selecting visual elements in the Claude Code on desktop preview**

The app preview in Claude Code on desktop, which shows a running app inside the desktop interface, also accepts input from the user. A person can select visual elements in that preview and pass feedback about them directly to Claude, which then iterates. Anthropic introduced this element selection on February 20, 2026, as part of the update that let the desktop app start development servers and preview running apps.